**Q: I named my Claude skill's folder notion_project_setup and the main file skill.md. Capitalization and underscores don't matter, do they?**

Both names need to change. Anthropic's "The Complete Guide to Building Skills for Claude" requires the main file to be named exactly SKILL.md. The name is case-sensitive, and variations such as skill.md or SKILL.MD are not accepted.

The folder must use kebab-case, meaning lowercase words joined by hyphens, so yours should be notion-project-setup. Spaces (Notion Project Setup), underscores (notion_project_setup) and capitals (NotionProjectSetup) are all ruled out.